**Q: If `managed-mcp.json` is broken, I'd guess sec-default treats it as listing no servers and lets plugin tools through. Does it?**

It does the opposite. When the file is present but cannot be read whole, the policy read marks it `managedMcpServersUnreadable`, and Claude Code's sec-default mod refuses every such `user`-tier tool registration at `tool.register` while the mark stands. Its servers are never taken for none. The only other readers of the mark are `tool.list` and `tool.offer`, so a person's plugins still load and still set what is not pinned. Warnings are handled separately: a server the file names still counts as named when the engine dropped it with a warning, and a warning about a server that loads is no failure.